Dmitri, a freelancer, launches many `claude -p` workers and is tired of passing the same option to each one so that they accept notes from his other Claude Code sessions unattended.

He can set the value once at the user level. In Claude Code's cross-session messaging (v2.1.224 or later on macOS and Linux, v2.1.234 or later on native Windows), `crossSessionInbound` chooses what a session does with incoming messages, and `accept` delivers each one to Claude. He adds it to `~/.claude/settings.json`:

```json
{
  "crossSessionInbound": "accept"
}
```

This approach has two limits. The value applies to his other sessions too, so it isn't confined to the workers. It also doesn't override a project's `hold` or `refuse`. In a client project whose `.claude/settings.json` sets one of those, he needs `accept` in the worker's `--settings` value instead.